Rafael is testing a sales-demo tool he built on Zoom. When a colleague begins presenting slides, the area reserved for them stays hidden, and he needs to know what his code should do at that moment.

His tool runs the Zoom Meeting SDK for Windows in Custom UI mode, so the app supplies the whole interface. The reserved area is the share render, a separate SDK child window for screen shares that is kept hidden until someone shares. As the partner-built Zoom plugin in anthropics/knowledge-work-plugins shows, the start of sharing arrives via `onSharingSourceNotification`, and the app then makes three calls:

```cpp
// When sharing starts (via onSharingSourceNotification):
pShareRender->SetShareSourceID(shareSourceID);
pShareRender->Show();
pShareRender->SetViewMode(CSM_FULLFILL); // or CSM_LETTER_BOX
```

`SetShareSourceID(shareSourceID)` gives the share render the share source's ID, and `Show()` reveals the window that was hidden earlier. For `SetViewMode()`, Rafael picks either `CSM_FULLFILL` or `CSM_LETTER_BOX`.